Before a trial production run, a co-packer sends Marisol, who makes hot sauce, an agreement in which both sides promise to keep each other's information secret for two years. She wonders whether a review should warn her about that promise.

Under the contract-review skill in Anthropic's Small Business plugin, it should not. The skill's gotchas file treats a standard mutual NDA (non-disclosure agreement) confidentiality clause with a 2-year duration as market-norm. Its example of a bad response is:

```
Claude: "🔴 Red flag: Confidentiality clause imposes obligations on both parties."
```

Its example of a good response is:

```
Claude: [skips; does not flag]
```

Calling an ordinary mutual clause a red flag destroys the signal-to-noise ratio of the summary, according to the file. If Marisol's clause is the standard kind, the skill has Claude pass over it and keep red flags for non-standard terms.